A solve rate of 78.2% would read 78.8% if one Claude Fable 5.2 attempt were excluded. At a 128,000-token limit per turn, the evaluation environment's safety monitor halted that attempt early, although its changes so far passed the tests. That run also included one safety refusal, while Fable 5.2 drew none at 16,384 or 64,000 tokens. Claude Opus 5.5 refused twice in each 16,384-token run and once in each larger-limit run, at 64,000 and 128,000. Every such attempt was marked a failure in Anthropic's repository-task output-cap benchmark.